The Control Plane plugin on the Claude marketplace includes a check aimed at cloud costs. According to its listing, it compares the CPU and memory that workloads use against the CPU and memory reserved for them. The comparison is meant to find over-provisioned workloads, which the listing identifies as inflating the user's cloud bill.